**One of my users moved their Claude files somewhere other than `~/Claude/`. I'm copying their Claude Desktop data to a new machine, so I only need the new location, right?**

You need both locations. In Claude Desktop on third-party (3P), projects that already had a folder in the earlier location go on using it, so copy the previous folder as well as the current one, each to the same path on the new device.

Look up the current folder on the old device before you quit the app. It appears under **Storage folder** in **Settings > Desktop app**. Versions earlier than 19.9903.0 show it in a different place, under **Cowork files** in **Settings > Cowork**.